**A lot price in the bid comparison**

A supplier who writes "$240 per lot of up to 100 pcs" has not given a price per piece. The bid comparison in the `supplier-quote-request` skill leaves that bid unranked at the affected quantity break and does not enter a zero for it. The reader sees "not quoted per unit" in the cell, next to the verbatim text held in `as_quoted`. This is the rule for a null `breaks[].unit_price` in the supplier-bid contract of Anthropic's claude-for-manufacturing plugin.

```yaml
unit_price: null
as_quoted: "$240 per lot of up to 100 pcs"
```